The value `2026-10-21` appears in the Claude API reference's sample call for listing the members of an RBAC Group, where curl sends it as a header:

```bash
-H 'anthropic-version: 2026-10-21'
```

That header is `anthropic-version`. On List RBAC Group Members (`GET /v1/organizations/rbac_groups/{rbac_group_id}/members`) it holds a string and is marked optional. Organizations must be on Claude Enterprise to use this endpoint.